Merging or splitting Claude Enterprise organizations requires a full rebuild, because nothing crosses the organization boundary that surrounds members, groups, settings, and data. A split from one organization into two involves standing up a second organization, sorting out domain verification across both, and re-provisioning the members who move. A merge of two into one hits the same wall from the opposite side. Both changes disrupt the people affected, which is worth weighing before committing.